**Research requires web search**

Research, the Claude feature that conducts multiple connected searches and returns a cited answer, has an important prerequisite: web search must be turned on for it to function. A user on a paid plan (Pro, Max, Team, or Enterprise) who enables Research in Claude on the web, Claude Desktop, or Claude Mobile therefore needs web search enabled as well. With web search off, Research does not work.